Priya, a recruiting manager, linked her Google Calendar to Claude months ago and learned the ground rules: Claude reaches her data only when she asks a question or requests an action that needs it, and it retrieves the minimum required. She is now trying Claude Meetings, which is in beta, and assumes the same rules carry over because it relies on the same calendar link.

That assumption is not safe. Claude Meetings (beta) does use her Google Calendar connection, but it works differently from the privacy and data handling that applies to the Google Workspace connectors for Gmail, Calendar, and Drive. Priya should treat Claude Meetings as its own feature and read the Claude Help Center article titled Use Claude Meetings to learn how it behaves.